Kwame's script reports exactly 20 requests for a popular connector, though he knows far more colleagues asked for it. He is reading only the first page.

The Claude API's List Connector Request Requesters endpoint returns 20 entries by default, and `limit` raises that to at most 100. To get the rest, he takes the top-level `next_page` value from the response and sends it as the `page` query parameter in the following request:

```bash
curl -G https://api.anthropic.com/v1/organizations/connector_requests/$DIRECTORY_CONNECTOR_ID/requesters \
    --data-urlencode "page=$NEXT_PAGE" \
    -H 'anthropic-version: 2026-10-21' \
    -H 'anthropic-beta: ce-connectors-2026-09-16' \
    -H "Authorization: Bearer $ANTHROPIC_API_KEY"
```

The token is an opaque cursor, so he passes it back unchanged. `next_page` is a string or null, and his loop continues while it holds a string.

The beta header shown is mandatory. The Connectors API is in beta for Claude Enterprise organizations only, not Claude Platform (Claude Console) organizations or those with HIPAA readiness enabled.